**Q: My setup script runs `claude plugin enable formatter` and dies on the second run. Shouldn't enabling something that's already on count as success?**

Claude Code treats it as a failure exit. If the plugin is already enabled at the resolved scope, the command prints `Plugin "formatter" is already enabled` and exits `1`. Disabling an already-disabled plugin with `claude plugin disable` likewise prints `Plugin "formatter" is already disabled` and exits `1`.

To tell this apart from a real error, add `--json`:

```bash
claude plugin enable formatter --json
```

The last line of stdout is a JSON object. For an already-enabled plugin it contains `"failureCode": "already_in_goal_state"` and `"alreadyInGoalState": true`, so your script can check for either and treat that case as success.